**Q: I'm grouping Claude for M365 spans by `session.id` to get one row per chat. Safe?**

Not entirely, because one `session.id` can cover several chats. In the OpenTelemetry data that Claude for Excel, PowerPoint, Word, and Outlook send to your collector, `session.id` is a random identifier the add-in generates when the task pane loads. A new value replaces it when the chat is cleared, for example when the user starts a new chat, deletes all chats, or signs out.

Opening an earlier chat from the history list does not change it. A user who works in one chat and then reopens an older one produces turns from both chats under the same `session.id`.